**Anatomy of a request to Claude in Microsoft Foundry**

A call to Claude through Microsoft Foundry has four parts worth examining: the credential, the `model` value, the response body, and the response headers.

**The credential.** Foundry accepts API keys and Microsoft Entra ID tokens at endpoints of the form `https://{resource}.services.ai.azure.com/anthropic/v1/*`, where `{resource}` is the name of the Foundry resource. Entra ID is the option for an organization that wants Azure role-based access control (RBAC) and its existing identity management to govern who may call Claude. It must first be enabled on the resource. The caller then obtains an access token from Entra ID and presents it in a header:

```text
Authorization: Bearer {TOKEN}
```

**The `model` value.** What goes in `model` is the name of a deployment, meaning a model instance inside the resource. By default that name equals the model ID, so a default deployment of Claude Haiku 5.5 is addressed as `claude-haiku-5-5`. A team may instead create deployments with names of its own in the Foundry portal, for example to keep configurations, versions, or rate limits apart. If the deployment was named `haiku-support`, the request must say `haiku-support`.

**The response body.** The reply has the standard Claude API response format and contains the `usage` object.

**The response headers.** Foundry returns identifiers for debugging and tracing. One is `request-id`, and the other is `apim-request-id`, from Azure API Management. A support case should quote the two together, since the pair lets teams follow the request across both Anthropic and Azure systems.